# Decision guide: does Zapier suit this volume?

Zapier charges by the task, so call volume bears on whether it fits a small business. The build-connector skill in Anthropic's Small Business plugin covers the judgment in its Zapier reference, `use-zapier.md`. These questions follow its guidance to Claude.

**How many calls will run each month?** Work from the owner's own numbers. Forty work orders a day comes to about 1,200 a month.

**Which plan covers that number?** Look up current plans and task allowances at `zapier.com/pricing.md`. Quoting prices from memory is ruled out, since Zapier changes its tiers and allowances regularly.

**What happens past the limit?** Some plans pause calls and others bill them as overage, so tell the owner which applies. A paused plan is silent.

**Is per-task billing absurd at this volume?** A nightly pull of two thousand records is the reference's example. If so, Claude is to stop and say it plainly, and not present a bad Zapier bill as the only option. A scheduled export is usually the right answer at that volume. Hand-building against the app's raw API is still not justified.

**What can break after the build?** The reference names three failures. Reaching the task limit can block calls silently, depending on the owner's plan settings, which is why the overage question matters. The owner can disconnect the app account inside Zapier, breaking every call on that connection at once. Zapier can also deprecate a trigger or action version, usually with notice in its changelog and nowhere the owner looks.